A turn on the Claude Messages API can end up with more advisor consultations than its configured limit. This happens when the turn is resumed using a resumption token, part of the Resumable Messages beta. In that case the limit is enforced request by request, not across the turn. The setting involved is `max_uses` on the beta advisor tool (`advisor_20260301`), through which an executor model gets guidance from a higher-intelligence model.